**Decision guide: which Zoom Number Management endpoint handles this number?**

The Zoom Number Management API puts different kinds of phone number work on different paths. This guide follows the endpoint inventory in the Zoom plugin from Anthropic's `anthropics/knowledge-work-plugins` repository. Operation IDs, the names given to each method and path pair, appear in parentheses.

**To see, change or remove phone numbers in general,** use the `numbers` paths. GET `/number_management/numbers` (`listPhoneNumbers`) returns the list, and DELETE on that same path (`DeleteNumbers`) deletes numbers. For a single number, call `/number_management/numbers/{phoneNumberId}` with GET (`getPhoneNumber`) to read it or PATCH (`updatePhoneNumberDetail`) to update it.

**To allocate or unallocate numbers,** send PATCH to `/number_management/allocation` (`AllocateNumber`). One operation covers both directions.

**For BYOC numbers,** POST `/number_management/byoc_numbers` (`AddBYOCPhoneNumber`) adds them. The list of BYOC SIP trunks lives under the Setting tag, at GET `/number_management/sip_trunks`.

**For peering numbers,** turn to the Cloud Peering Provider Exchange tag. On `/number_management/peering_numbers`, POST adds (`addPeeringPhoneNumbers`), PATCH updates (`updatePeeringPhoneNumbers`), DELETE removes (`deletePeeringPhoneNumbers`) and GET lists (`listPeeringPhoneNumbers`). The listing for a provider is a separate path, GET `/number_management/carrier/peering_numbers` (`Listpeeringphonenumbersforprovider`).

**For ported numbers,** the Setting tag lists them at GET `/number_management/ported_numbers/orders` and gives details at GET `/number_management/ported_numbers/orders/{orderId}`.

**For SIP groups,** GET `/number_management/sip_groups` lists them. With the SIP trunk and ported number operations, it makes up the Setting tag's four operations, each of which uses GET.